Moving a computer use request to Claude Opus 5.6 on the Claude API is mostly deletion. A Python SDK call on Claude Opus 5 passed `betas=["computer-use-2025-11-24"]` to `client.beta.messages.create` with this tool:

```python
{
    "type": "computer_20251124",
    "name": "computer",
    "display_width_px": 1024,
    "display_height_px": 768,
}
```

The new call goes through `client.messages.create` with `model="claude-opus-5-6"` and without that beta header. The name, width, and height are removed, which leaves only the type of the toolset:

```python
tools=[{"type": "computer_toolset_20260801"}]
```